Every chess game uploaded to a training app gets a written post-mortem from Claude, and players read these days later, if at all. The app's Java backend still calls Claude one game at a time, at the standard rate.

Since no player is waiting on the reply, this work suits the Message Batches API on Claude Platform. It takes ordinary Messages API requests, processes them asynchronously, and charges 50% of standard prices. The trade is patience: answers are collected later instead of coming back on the same call.

The HTTP endpoint is `POST /v1/messages/batches`. In the Java SDK, batch operations hang off `client.messages().batches()`, so the developer submits with `create(...)`, checks progress with `retrieve(...)` and reads the post-mortems with `resultsStreaming(...)`, all on that same path.